A medical director at a Medicaid managed care organization asks whether one missing document should stop a whole review. Some omissions seem minor to him, and he would rather not hold every case until the file is perfect.

The Prior Authorization Review skill, a Claude Code skill in the anthropics/healthcare repository, addresses this in the Documentation Gap Check of its Intake & Assessment subskill. A gap is a document that the coverage policy requires but that was not found in the clinical data. When gaps exist, the skill tells Claude to inform the user and to list each gap with its criticality level and its specific request. Claude is also told to note that medical necessity can still be assessed if the gaps are non-critical. The director therefore sees every omission, and the criticality label shows him which ones leave the assessment able to go forward.